**Questions and answers about Cursor, the company**

These answers come from Anthropic's customer Q&A with Cursor co-founder Michael Truell.

**What is Cursor?**
It is an AI coding platform for building and shipping production software. Anthropic's Q&A notes that its users increasingly direct coding agents instead of writing every line by hand.

**Who uses it?**
Software engineers at more than 60% of the Fortune 500 use Cursor, according to the Q&A.

**When did work begin, and on what idea?**
Truell said, "We started working on Cursor at the end of 2022, and the premise was that eventually all of software was going to flow through models."

**How fast did the company grow?**
It went from 15 people to 700 in two years. Truell's phrasing was, "Two years ago, we were 15 people in a room, and now we're 700 people and serve over 60% of the Fortune 500."

**How did Truell view that period?**
He called it a great time to be working on a company, because a whole new set of companies with "different business physics" had been made possible.

**Apart from the models, why did Cursor choose Anthropic?**
Truell pointed to principles. Anthropic's commitment to them is well known where safety is concerned, he said, but it also covers how customers are served. He described a commitment, present from the start, to being a platform on which people can build lasting businesses.